`server-side-fallback-2026-07-01` is one of the betas that make a Claude refusal include the fields of fallback credit, the beta feature whose token a retry on a fallback model redeems. Two platforms don't accept it: Claude Models on Google Cloud (Google managed) and Amazon Bedrock. A request that sends this beta to either of them gets a 400 error.